Two locations are available for running an agent's tools in Claude Managed Agents (beta): containers in Anthropic's infrastructure, or infrastructure that you operate. Picking the second changes how mounted resources and memory stores behave, so assumptions from the first do not carry over unchecked. The choice is recorded on the environment, the reusable template a session references, in `config.type`, whose value is `"cloud"` for Anthropic's containers and `"self_hosted"` for yours.